**Q: Can I request a credit token for a Claude refusal that already happened? The original call went out without any beta flags.**

No. With fallback credit on Claude Platform, whether a token exists is settled by how the original request was sent. The token is what lets a retry on another model pay cache read prices for tokens the refused request had read from cache, and a refusal includes one only if that request carried the beta. Yours didn't, so there is nothing to redeem, and turning the beta on for the retry won't produce a token. Going forward, send the beta header value `fallback-credit-2026-07-01` on each request that might be refused, since you can't add it once the refusal has arrived.